**Didn't Claude summarize those 50 million meetings for Otter?**

No. That figure belongs to Otter's own model. Anthropic's case study on Otter, the AI Meeting Assistant, reports that in the year before the case study, Otter announced it had used its own model to summarize over 50 million meetings. Claude enters the account after that announcement. The case study says that with the help of Claude, Otter can extract more valuable insights from the millions of meetings it processes every day. Keep the two numbers apart: "over 50 million" counts meetings summarized by Otter's own model, while "millions" a day describes the volume of meetings Otter processes.